**Exported events as input to `axt-verify events FILE`**

Access Transparency events exported from the Activity Feed belong in your archive next to your saved checkpoints. Given to `axt-verify events FILE` at any later date, they are proven to be still committed in the transparency log (beta) under its current checkpoint. The command does not re-read the feed, so it cannot show how the feed serves those events now. For that, re-export the same range and compare it with the export you kept.